# Comparing the old and new working directory in a hook (TypeScript Agent SDK)

A hook that tracks a change of working directory gets both ends of the move from the TypeScript Agent SDK: the old value in `old_cwd` and the new value in `new_cwd`. Both are required strings, so code can use them without an undefined check. They arrive on the event whose `hook_event_name` is `"CwdChanged"`, and the type describing it is `CwdChangedHookInput`.

```typescript
function logMove(input: CwdChangedHookInput) {
  console.log(`${input.old_cwd} -> ${input.new_cwd}`);
}
```